**Messages API error codes outside status 400**

`linked_organization_billing_unavailable` and `linked_organization_spend_limit_reached` are error codes of the beta Claude Messages API that carry HTTP status 402. `linked_billing_required`, `organization_media_urls_disabled`, `permission_not_held`, `user_profile_billing_not_authorized` and `user_profile_not_billable` carry 403. `thread_not_found` comes with 404, `skill_read_blocked_undecryptable` with 409, `request_body_too_large_after_decoding` with 413 and `contract_spend_limit_reached` with 429. Each appears in `error.details.error_code` of the response body, and the API has further codes besides these.